**One of our services enabled previews for a Managed Agents session, so shouldn't my worker reading the same session get incremental text too? It only gets complete messages.**

The opt-in doesn't carry over. In Claude Managed Agents (beta), `event_deltas[]` is set per connection, not per session, so your worker has to request previews on its own stream. In Python:

```python
stream = client.beta.sessions.events.stream(
    session_id=session.id,
    event_deltas=["agent.message"],
)
```

If the worker has opted in and still sees buffered events with no `event_start` or `event_delta`, the other explanation is that the turn ran on a different thread. A connection previews only the thread it reads. List `GET /v1/sessions/{sid}/threads` to find which thread ran, then open that thread's stream with the same opt-in.